**Closing a protected path that srt left readable**

Closing a protected path that stays readable through an entry written by Anthropic Sandbox Runtime (srt) on Windows (alpha) takes two steps, and the first must be done by the object's owner or from an elevated prompt. First, take the entry off. A copy inherited from a directory above is cleared with:

```
icacls "<path>" /inheritance:e
```

An entry set explicitly on the object is cleared with:

```
icacls "<path>" /remove:g "*<sandbox group SID>"
```

Second, rerun `srt-win profile grant`. The applicable command appears in the `reason` field of the item srt reports.